`pending_permission_requests` is always present on a successful `initialize` response from Claude Code v2.1.268 or later. The array, found on the control-response wrapper in the protocol that the TypeScript Agent SDK uses, is empty when the process has no unresolved permission request. Earlier Claude Code versions could leave the field out. A client that parses the wire protocol itself should therefore read a missing field as the sign of an older CLI, not as proof that nothing is pending.